An analyst at a coffee-subscription company writes a field-selection expression as if it were aimed at the whole API response wrapper, then runs it on a listing of Claude agents. The results don't match what she pictured.

The Anthropic CLI (`ant`) evaluates `--transform`, a GJSON path that picks values out of JSON, once for each item when the endpoint is a list. Paths are therefore written from the point of view of a single record:

```sh
ant beta:agents list --transform '{id,name,model}' --format jsonl
```

There is one exception. Combined with `--format raw`, the path runs against the whole page:

```sh
ant beta:agents list --transform "$PAGE_PATH" --format raw
```

`PAGE_PATH` holds her page-level expression. An explicit `--format` is needed at a terminal in any case, since the `explore` interface that opens without one ignores `--transform` on lists.